Short on space, a junior analyst considers ending his peer table with one middle figure per column and dropping the rest. The Task 3 valuation workflow of the initiating-coverage skill, in Anthropic's financial-services repository, rules that out with a line marked **CRITICAL**: "The statistical summary (max/75th/median/25th/min) is MANDATORY."

The comparable companies table therefore carries five summary rows across its numeric columns: maximum, 75th percentile, median, 25th percentile and minimum. In the illustrative table, EV/EBITDA (enterprise value divided by EBITDA) on Next Twelve Months estimates reads 15.2x, 14.1x, 13.8x, 12.5x and 11.2x in that order.

Three of those rows get used in the next step. The workflow applies the median multiple to the target's EBITDA, the 25th percentile as the conservative case and the 75th percentile as the optimistic case.